**Monorepo here. Each package has its own `.claude/skills` folder. Will Managed Agents find those when I mount the repo?**

The startup scan won't find them. When a Claude Managed Agents session mounts a repository through the `github_repository` resource, discovery covers `.claude/skills/<skill-name>/` at the repository root. A `.claude/skills` directory inside a package subdirectory is left out of that scan.

Those package-level skills can still surface later, when the agent reads files under that subtree. That depends on the agent working in that part of the repository, though. For a skill that should be available from the beginning of the session, place it in its own directory under the root `.claude/skills`.